Internal use, in Anthropic's Cyber Verification Program (CVP), is security work on your own organization's code, products, and infrastructure. The term also covers bug bounty research and coordinated disclosure, as long as you do that work independently, within the program's rules, and not for a client. All three CVP tiers (Defense Access, Red Team Access, and Specialized Access) cover internal use once approved. It is also the only use that CVP allows by default, since work for customers needs a further approval.